**Everything my Managed Agents session does happens inside the sandbox, correct? Web lookups included?**

Not quite. In a Claude Managed Agents (beta) session, file writes, bash commands and the other tool calls execute inside the sandbox, but web search and web fetch are the two exceptions: they run outside it.

Running outside doesn't free them from the environment's network rules. With `limited` networking, the `allowed_hosts` list applies to web search and web fetch as well, and when no hosts are listed they return no pages or search results. Add the hosts your agent needs to that list. If the task doesn't use the web, disable both tools in the agent's Python SDK tool definition:

```python
tools=[
    {
        "type": "agent_toolset_20260401",
        "configs": [
            {"name": "web_search", "enabled": False},
            {"name": "web_fetch", "enabled": False},
        ],
    },
]
```